**Keeping session sign-ins out of all decrypted requests**

You can stop a Claude Code session's own sign-in header from being forwarded on any request the self-hosted Agent Proxy decrypts, while saved credentials that set the same header continue to be added by the proxy. The cost is that runners, the machines or containers that take sessions, must then register directly. This behavior comes from putting `Authorization` among the headers you strip.